**Identity and secrets in self-hosted Claude Managed Agents**

Agents on a self-hosted Claude Managed Agents server call outside systems, which raises two questions. How does an outside system know which agent is calling? Where do the credentials that agents use live? The server has three features for these questions.

*Agent identity* lets an MCP (Model Context Protocol) server or a gateway treat agents individually. Your Managed Agents server signs a short-lived JSON Web Token (JWT) that names an agent, and it sends the token with that agent's MCP calls. The system that gets the token is called the receiver. It verifies the token against public keys that you publish, and it can then grant that particular agent its own access. A ticketing gateway, for example, could give a triage agent and a reporting agent different access.

A *secret manager* is where the server can keep vault credentials. Four products are supported: AWS Secrets Manager, Google Cloud Secret Manager, HashiCorp Vault and Azure Key Vault.

*Environment variable credentials* cover commands that an agent runs in its sandbox. The sandbox holds only a placeholder, and a component called the egress gateway puts the real value into the agent's requests. The command can call the service while the secret stays out of the sandbox.

Self-hosted Claude Managed Agents needs access that you request by contacting your Anthropic account team. If you belong to a Claude Console organization that already has access, sign in at https://platform.claude.com and switch to that organization.